**Q: IT operations controls for SOX 404: what's covered?**

In the audit-support skill of Anthropic's finance plugin, IT operations is one of three groups of IT general controls (ITGCs), which are controls over the IT environment that support the reliable functioning of application controls and automated processes. The group covers five areas: batch job monitoring and exception handling; backup and recovery procedures, which include regular backups and tested restores; system availability and performance monitoring; incident management and escalation procedures; and disaster recovery planning and testing. The other two ITGC groups are access controls and change management.